A build engineer at a ticketing company discovers by accident that a package deep in the codebase has been abandoned by its authors. He wants to learn about such packages automatically, without reading hundreds of project pages.

OpenSSF Scorecard does this job. It automatically scores every dependency on signals like branch protection, fuzzing coverage, signed releases and maintainer activity. It runs in continuous integration (CI) and helps identify unmaintained packages.

Anthropic's "Zero Trust for AI Agents" guide explains why the check matters: most software supply chains are mostly open source, and most open-source projects have no service-level agreement. The guide recommends wiring Scorecard in alongside an AI Bill of Material (AI-BOM), which tracks model provenance, training dataset lineage and fine-tuning parameters. With both in place, the engineer's model components and code dependencies carry the same risk signals.